"Claude Rearview Roadmap Review: October 2026" is the title of a live webinar that Anthropic listed for Oct 22, 2026, from 2:00 to 2:45 PM PT. As announced, the Anthropic product team was to use the session to look back at what had shipped. The team was also to explain what each change meant for an organization's admins and for its users.